**Q: In a RAG setup some of my text is what users ask and some is knowledge-base content. Is there a way to flag which is which?**

Yes, there is an argument for this called `input_type`. The evaluation in the July 2, 2024 Claude Cookbook guide on retrieval augmented generation (RAG), a guide that builds its system on Voyage AI embeddings, says `input_type` can be passed to specify what kind of text the input is. It names two values:

- `"query"` marks the input text as a query.
- `"document"` marks the input text as a document.

In your case, a user's question corresponds to `"query"`, and a passage from your knowledge base corresponds to `"document"`.